**Timeline: Web Search in Claude, March to May 2025**

Web search is the feature that lets Claude, Anthropic's AI model, look things up on the internet while answering a user. Anthropic released it to a limited group first and widened access about two months later.

**March 20, 2025: announcement.** Anthropic published a post titled "Claude can now search the web," which said that people could use Claude to search the internet and receive more up-to-date and relevant responses.

**March 20, 2025: who had access.** The feature launched as a feature preview. It was open to all paid Claude users in the United States. People on the free plan and people in other countries were not yet covered, and Anthropic said that support for free-plan users and for more countries was "coming soon."

**March 20, 2025: how it was switched on.** An eligible user toggled on web search in their profile settings and then started a conversation with Claude 3.7 Sonnet. From that point, Claude 3.7 Sonnet searched the web to inform its response when applicable.

**May 27, 2025: expansion.** Anthropic added an update to the original post: "Web search is now available globally on all Claude plans." The two limits stated at launch, paid plans only and United States only, no longer applied as of that date.

| Date | Plans | Geography |
|---|---|---|
| March 20, 2025 | Paid plans (feature preview) | United States |
| May 27, 2025 | All Claude plans | Global |